A developer of a math tutoring site estimates the size of each follow-up request by measuring the text she can see in the history. On Claude Opus 5.5 her estimate keeps coming in low, even though the reasoning text in the earlier response is empty.

The gap comes from how the Claude API counts a kept thinking block, the block that represents Claude's reasoning. It counts at the length of the full thinking, even when its `thinking` text is empty. Claude Opus 5.5 keeps these blocks from all earlier turns by default.

In one example on Claude Opus 5.5, the first request had 64 input tokens and 505 output tokens, of which 163 were hidden thinking. The follow-up request had 583 input tokens. Visible text alone therefore undercounts the input. She can use token counting to measure the conversation before sending it.